`items.multiagent.multiagent_20261001.subagents.enabled` is a nested block of the `anthropic_beta_agents` data source in the Anthropic Terraform provider. It belongs to `subagents`, the setting for whether an agent can spawn session threads, and it has two read-only attributes:

```text
items.multiagent.multiagent_20261001.subagents.enabled
  inline_agents (Attributes)
  predefined_agents (Attributes List)
```

`inline_agents` says whether the agent can define inline agents, which are not saved, when it spawns session threads. `predefined_agents` lists the saved agents that this agent can spawn as session threads, each resolved to a specific version.